An operations developer at a travel agency wrote a script that switches the booking agent to its freshly reorganized memory as soon as a new store ID appears. Now and then the agent ends up with only part of its notes.

The script is acting too early. The reorganizing job is a dream in the Claude API's Dreams API (beta, header `dreaming-2026-04-21`), which reads a memory store plus past sessions and writes an improved version. The ID in `outputs` can show up while the dream is still `running`. Only `status` `completed` means that the dream finished and its output memory store holds the complete result. His script should poll until `status` is `completed`, then read `memory_store_id` from the single item in `outputs`. It should also handle `failed` and `canceled`, the other two final statuses, as cases with no guarantee of a complete result.